`CLAUDE_CODE_REMOTE_MCP_CONFIG` (Claude Code v2.1.299 or later) is the path to a file in `CLAUDE_CONFIG_DIR` that holds the MCP servers delivered by the control plane. In a self-hosted environment (public beta, Team and Enterprise plans), the runner sets it along with `CLAUDE_CODE_REMOTE` and `CLAUDE_CODE_ENVIRONMENT_KIND`. A wrapper script that rebuilds the child's environment must carry all three over unchanged. If `CLAUDE_CODE_REMOTE` arrives without either of the others, the child stops stdio, HTTP, and SSE servers that the wrapper added with `--mcp-config` and that an update of the delivered servers omits.